Revenue of USD 18,400 against February's USD 15,200 (+21%), cost of goods sold of USD 7,360 against USD 5,776 (gross margin 60% against 62%), and net income of USD 4,150 against USD 3,100 (+34%) are the March 2024 inputs for a sample candle business. Three drivers come with them: a spring collection launched March 8, beeswax costs up about 8% from a new supplier, and higher Shopify fees due to volume, with expenses otherwise flat. Converting these figures and drivers into plain language for the owner is what the worked profit-and-loss example in the month-end-prep skill of Anthropic's Small Business plugin demonstrates.